On Monday, a café owner named Lucas had Claude put a chart of monthly sales on a slide for his lender. On Wednesday he corrected two figures in the spreadsheet, reopened the slides and saw the old bars still there.

That is how charts work in Claude Slides, the feature that builds decks in a conversation with Claude. To get a chart, you tell Claude what data to show, or name the file or connected tool the data is in, and Claude draws it on the slide. The chart shows the data from when Claude built it, so later changes to the numbers don't appear on their own.

Lucas needs to ask for an update, for example: "The sales figures changed. Update the chart on slide 3 from the attached spreadsheet." He should then check the chart against the spreadsheet before presenting.